Diego wrote a small helper that fetches a credential for his university's outbound proxy. Sessions still can't reach the network, and the logs never show him what the helper printed.

He maintains a runner, the process that executes cloud sessions inside his network for Claude Code self-hosted environments (public beta on Team and Enterprise plans). He passed the helper with `--proxy-authorization-command`, the flag for an authenticating egress proxy. The runner never logs the header value and redacts the command's stderr, so the way to debug is direct: Diego runs the command himself on the runner host and confirms that it prints the whole header value on stdout.

A different symptom has a different cause. If the runner exits at startup with `could not start the proxy-authorization listener`, it couldn't open its loopback listener.